**Fetching a quarter of Claude usage**

Three months of Claude usage or cost can't be fetched in one analytics call; the period must be divided into requests of 31 days or less, and per-minute (`1m`) data into requests of at most 24 hours. History reaches back no more than 456 days and never before January 1, 2026. The legacy Usage and Cost API accepted arbitrary ranges, so migrated code needs this splitting. In the beta Usage and Cost Analytics API, the history limits apply to `starting_at`, and any request that sets `time_bucket_width` must supply `ending_at`.